A hospital research administrator reviewing a draft protocol asks what visiting monitors will check and what her site must open up to them. The example text in Section 10.1.8 of the NIH/FDA clinical trial protocol template in Anthropic's clinical-trial-protocol skill covers both points and can be customized as needed. Monitors follow written Standard Operating Procedures (SOPs) to verify that the trial is conducted, data are generated, and biological specimens are collected, documented and reported in compliance with the protocol, ICH GCP (International Conference on Harmonisation Good Clinical Practice), and applicable regulatory requirements. Its examples of those requirements are Good Laboratory Practices (GLP) and Good Manufacturing Practices (GMP). The investigational site provides direct access to all trial-related sites, source data/documents and reports, for monitoring and auditing by the sponsor and for inspection by local and regulatory authorities.